For a weekend hackathon, a developer is building a trivia generator on the Claude API. She usually sets a calendar reminder to delete temporary credentials afterward, and she often ignores it.

A Developer API key can end on its own schedule. You choose its expiration when you create it on the API keys page of the Claude Console (`platform.claude.com/keys/api-keys`). The choices are:

* A preset: 3 hours, 1 day, 7 days, or 30 days
* A custom date and time
* **Never**, meant for keys you keep in a secrets manager and rotate yourself

For the hackathon, a custom date and time set to Monday morning replaces the reminder. The choice deserves a moment's thought, because the expiration can't be changed after the key is created. If the trivia project outlasts the weekend, she will need to create a new key.